A bookkeeper at a small crypto fund spends most of each month-end scrolling through exported spreadsheets, hunting for anything that looks wrong. She wants something that reads the file first and tells her where to look.

The tres-report-analyzer skill is built for this job. It belongs to the TRES Finance plugin for Claude Code, published in the GitHub repository anthropics/claude-plugins-community. The skill analyzes TRES Finance report exports in XLSX format and produces an automatic findings summary that highlights anomalies, key metrics and action items. Its stated goal is to save users hours of manual spreadsheet review by surfacing anomalies, failed checks, large movements and key metrics.

To use it, she uploads the TRES export and asks for a review. The skill has Claude identify the report type, run report-specific checks and present the most important findings first.